Which values may be edited, and which must stay? A developer at a courier cooperative asks this while recreating Anthropic's access roles in the co-op's own provisioning scripts. The IAM roles serve an Amazon S3 bucket for customer-owned storage under Enterprise Frontier Safeguards (EFS, in beta), and the CloudFormation template from the Claude Console's **Connect storage** dialog is the model to copy.

Each role has two parts to carry over:

1. **Trust policy.** Copy it whole, set the external ID to the value displayed by the **Your own tooling** option, and alter nothing else.
2. **Permissions.** Copy them, then swap the template's references for your own values, including your region and your KMS key's ARN.

The permissions for `transcripts` are found in `TranscriptsRolePolicy`, and those for `review` are in `ReviewRolePolicy`.